Recognizing members who earned a badge in Claude Academy, Anthropic's site of courses on using Claude, means finding out whether each member got the course's badge and at what time. One field on the Admin API's enrollment record answers both questions for a Claude Enterprise organization. In Anthropic's SDKs, a Java developer calls `badgeIssuedAt()`, a PHP developer reads `badgeIssuedAt`, and C# or Go code reads `BadgeIssuedAt`. In the JSON response the field is `badge_issued_at`.